**Integration intake sheet: four services, four vault credentials in Claude Managed Agents (beta)**

Before an agent can use a third-party service, someone has to record how that service authenticates. In Claude Managed Agents the answer becomes a credential in a vault, registered once and referenced by ID at session creation. That spares the team from hosting a secret store or sending tokens on each call, and it preserves a clear view of which end user the agent acted for. This sheet shows four completed entries.

| Service | How it authenticates | Type | Keyed by |
|---|---|---|---|
| Slack MCP server | OAuth 2.0, as the user | `mcp_oauth` | `mcp_server_url` |
| Linear MCP server | Fixed API key | `static_bearer` | `mcp_server_url` |
| OAuth-protected MCP server | The agent calls as itself | `wag` | `mcp_server_url` |
| Notion API | Environment variable | `environment_variable` | `secret_name` |

**Linear.** A fixed token, such as an API key or personal access token, needs no refresh flow, so its Python `auth` object is short:

```python
auth = {
    "type": "static_bearer",
    "mcp_server_url": "https://mcp.linear.app/mcp",
    "token": "lin_api_your_linear_key",
}
```

When the agent connects to a server at that URL during a session, the token is injected automatically.

**The `wag` entry.** No token is stored for this type, and the agent acts as itself instead of as a user.

**Notion.** Here `secret_name` is the variable's name, for example `NOTION_API_KEY`. The sandbox receives only an opaque placeholder, the real secret replaces it at egress on outbound requests, and the agent never sees the value. Two checks apply before approval. The client must send the secret verbatim in its request, and the sandbox must not be self-hosted, where this type is not yet supported. A self-hosted deployment can get equivalent behavior from its own egress proxy that swaps placeholders for secrets.